The Affinity plugin for Claude lists 24 tools in the Claude marketplace. Three of them are create tools: `create_list_entry`, `create_note` and `create_reminder`. Each of the remaining 21 tools has a name that begins with the `get_` prefix, for example `get_company_info`, `get_notes` and `get_meetings`.